Staleness, uneven coverage, inherited bias, and source amnesia are the four characteristic knowledge failures of an AI model listed in Claude Academy's AI Capabilities and Limitations course. Staleness is out-of-date information. Uneven coverage means the model is well-stocked on some topics and thin on others. Inherited bias concerns what the model counts as "default" or "normal." Source amnesia is the inability to attribute where a piece of knowledge came from.